**Stopping local MCP servers in Claude Desktop takes two settings**

Local servers in Claude Desktop can come from users who add MCP servers themselves or from desktop extensions that run their own. An Enterprise plan owner who wants neither kind running changes two beta settings on the same page, Organization settings > Plugins > Connectors. Choosing "Block all desktop extensions" handles the servers that extensions run. Keeping user-added servers from starting is the job of "Allow local MCP servers", which the owner turns off. Members need Claude Desktop 4.29.0 or later for either to take effect.